**Does the thread helper need to hit a 404 before it notices that a fallback model answered?**

No. The SDK thread helper inspects `usage.iterations`, and a `fallback_message` entry there tells it that a fallback model wrote the response. A message thread (beta, header `message-threads-2026-08-12`) is tied to one model, so the API doesn't store such a turn and it can't be continued from its `id`. The helper therefore keeps the response in its conversation and, on your next turn, goes straight to a new create request with the full conversation.

That request carries the `model` and `fallbacks` values you set, so the helper doesn't switch you to the fallback model. Server-side fallback is available with threads on the Claude API.